**Worked example: three laptops and one Claude for Government change**

An agency administrator updates a usage limit in the Claude for Government portal at 9:00. Three laptops run Claude Desktop and are already connected to Claude for Government. When does each app next look for the change?

*Laptop A runs version 3.1623.4, and the app is open.* This version is later than 1.46388.1, so it re-checks about every 10 minutes. Its next check should come by roughly 9:10.

*Laptop B runs version 1.34493.0, and the app is open.* Versions earlier than 1.46388.1 re-check about every 30 minutes, so the next check could come as late as about 9:30. This laptop is also behind the version to deploy for Claude for Government, which is 3.1623.4 or later.

*Laptop C has Claude Desktop closed until 9:03.* Starting the app triggers a check at that moment, because Claude Desktop re-checks Claude for Government at every launch as well as on its periodic schedule.

The times for laptops A and B are estimates, since both intervals are approximate.

Later, a new model becomes available and an older one is retired. The administrator asks whether the three laptops need a revised configuration profile, meaning the profile through which a device management system supplies the address of Claude for Government. They do not. The model picker reflects both the addition and the retirement with the existing profile in place. The app version is a separate question, because a model can need a newer version of Claude Desktop, and that makes laptop B the first one to review.